Someone reading a PHP call that starts a Claude Managed Agents session may notice that no model, system prompt or tools appear in it. They are defined elsewhere: `model`, `system` and `tools` are set on the agent, the reusable object made with `$client->beta->agents->create`, and the session simply references that agent. A session that needs different values for its own run uses the `agent_with_overrides` form of `agent`.

```php
$session = $client->beta->sessions->create(
    agent: $agent->id, // model, system and tools come from this agent
    environmentID: $environment->id,
    asyncTools: ['type' => 'enabled'],
    title: 'Refactor task',
);
```